**Q: I want our Richpanel AI agent to solve more conversations on its own, but I'm nervous about editing its instructions. What does the Claude connector offer here?**

Richpanel describes two relevant capabilities in the Richpanel AI connector for Claude. The first helps you know what to fix next: a ranked list of what is holding back your autonomous resolution rate, meaning the share of conversations the AI resolves on its own, with sample conversations attached. The second, which Richpanel presents as changing the AI safely, lets you edit the AI's instructions in a private draft and test them. You could take the top item on the ranked list, read its sample conversations, and then test a revised instruction in a draft.